**I reuse one query builder across our Claude Enterprise analytics calls. Grouping by product works for skills, but the chat projects call rejects it. What am I doing wrong?**

Your syntax is probably fine; the endpoint is the difference. The Claude Enterprise analytics endpoint `/apps/chat/projects` does not support the product dimension at all. A `product` entry is rejected there whether you put it in `group_by[]`, which breaks results out by a dimension, or in `filter[]`, which scopes results. Have your builder drop any `product` entry from both parameters when it targets `/apps/chat/projects`. Get Skill Usage (`GET /v1/organizations/analytics/skills`) does accept `product` in both parameters, which is why the same code succeeds for skills.